**Running a hook's check from the right checkout**

An endpoint file that Claude Code edits may sit in the repo or in a worktree, so a hook has to run its check inside whichever checkout contains the file. With the edited path in `$file`, the expansion `${file%/claims-api/routes/*}` yields that checkout, and `${file#"$PWD"/}` yields the relative path once the script has moved there. The checker itself is always called from `$CLAUDE_PROJECT_DIR`, the project directory. Claude Academy's example hook `api-policy.sh` is built this way, with exit code 2 when the directory change fails.

```bash
cd "${file%/claims-api/routes/*}" || exit 2      # the checkout that holds the file
found=$("$CLAUDE_PROJECT_DIR"/scripts/check-endpoints.sh "${file#"$PWD"/}")
```